**Comparison: ongoing duties for each MCP tunnel certificate option on Docker Compose**

In a Claude Enterprise MCP tunnel, the proxy (`mcp-proxy`) presents a server certificate from a certificate authority (CA) that the tunnel trusts. The option chosen at setup determines what remains to be done afterward.

| | Setup token | Your own CA | Your own server certificate |
| --- | --- | --- | --- |
| CA key in `data/` | Yes | Yes | No |
| TLS key and connect token in `data/` | Yes | Yes | Yes |
| Daily `renew-cert` job | Required | Required | Skipped; you renew the certificate yourself |

**Renewal.** For the first two options, the certificate lasts 90 days and this command replaces it when 30 days (`720h`) or less remain:

```bash
cd /path/to/mcp-tunnel && docker compose run --rm -T setup renew-cert --output=dir:/data --renew-before=720h
```

Try it once by hand; a fresh install logs `server certificate not yet due for renewal; skipping`. Then run it every day, with cron for example, under a user that has access to Docker, and raise an alert on failure.

**The setup token.** This option relies on the beta tunnel certificate API. Renewals don't need the token, so keeping it for the daily job is unnecessary. Have it revoked as soon as setup passes, because its holder can add or revoke a CA on the tunnel until revocation or expiry.

**Storage.** Under every option, guard `data/` with file permissions and encryption at rest, regard access to Docker as root access, and hold an encrypted backup that you refresh after each new CA or token.